Halfway through speaking a request into the Claude app, a real estate agent realizes he has given the wrong street address and rambled about a listing that has nothing to do with his question. He doesn't want that version to reach Claude. Dictation in Claude for iOS and Android, which turns speech into a written prompt, gives him a way out before anything is sent. After tapping the microphone icon and speaking, he chooses between two icons: the arrow icon sends the prompt, and the "X" icon cancels it without sending. He taps "X". Then he taps the microphone icon on the right side of the chat input field again, states the correct address, and this time finishes with the arrow icon.